**The original model reappears mid-conversation**

Ten minutes after a fallback model served a turn, the next reply might come from the model that the request names. That is allowed behavior on the Claude API, so logging, display and parsing code must work with both models. The mechanism that otherwise keeps a conversation with its fallback model works on a best-effort basis and expires roughly 1 hour after the most recent request it handled. In the server-side fallback beta, that mechanism is sticky routing.